**Decision Guide: Is the AI Fluency Course the Right Fit?**

"AI Fluency: Framework & Foundations" is a Claude Academy course on AI Fluency, the ability to work with AI effectively, efficiently, ethically, and safely. Use the cases below to judge whether it matches what you want.

**You want to work better with AI.** The course fits. Its focus is meaningful collaboration between humans and AI.

**You only want to study AI as a technology.** Expect a different emphasis. Technical concepts do appear, but collaboration is the main subject.

**You are unsure when to involve AI at all.** This is one of the intended outcomes. By the end, learners should feel confident choosing when and how to work with AI effectively.

**You share work that AI helped produce.** The course aims to leave you able to evaluate AI-assisted work and disseminate it responsibly. Its other two outcomes are a framework for thoughtful AI interaction and practical collaboration skills.

**You want new techniques while keeping your current outlook.** Be ready for more than that. The course holds that practical skills are only part of effective AI collaboration, and that a fundamental shift in how we think about working with AI is needed as well.

**You have never used Claude.** That is no barrier. Claude is Anthropic's AI assistant, and each exercise in the course comes with clear guidance so that first-time users can begin.